**Why Code-only users may gain the Claude tab in Claude Desktop on 3P**

Users of Claude Desktop on 3P (third-party) who had only Code can find the Claude tab added after December 17, 2026. This will happen on releases that come after 4.4212 and its hot fixes, which stop reading a deprecated key that older releases still honor. Setting `desktopHome` to off prevents the extra tab. On those newer releases, a device profile made up solely of settings past their deprecation date counts as not installed. The leftover key behind the change is `coworkTabEnabled`, labeled "Allow tasks".